**Q: I uploaded my CSV to the Files API and have an ID. Is that enough for a Managed Agents session to use it?**

The Claude Cookbook Slack data analyst bot (Python) takes two more steps after the upload. It mounts the file into the Claude Managed Agents session with a file resource, which pairs the Files API ID with a path. It also appends that path to the user's question so the agent knows where to find the data:

```python
resources = []
mount = "/mnt/session/uploads/data.csv"
resources.append({"type": "file", "file_id": uploaded.id, "mount_path": mount})
question += f"\n\nThe data is mounted at {mount}."
```

`uploaded` is the result of `client.beta.files.upload`. The list is passed as `resources=resources` to the beta call `client.beta.sessions.create`. When a mention has no attachment, the list stays empty and the sentence about the mount isn't added.